**Answering permission prompts with your own code in the TypeScript Agent SDK**

An application that wants its own logic or interface to answer tool permission requests can supply a function in place of the interactive prompt. That function runs at one specific point: when permission evaluation for a tool call ends in a prompt. The TypeScript Agent SDK calls it `canUseTool`, and its type is `CanUseTool`. Here, `askPerson` stands for a function the application writes:

```typescript
const canUseTool: CanUseTool = async (toolName, input) =>
  (await askPerson(toolName, input))
    ? { behavior: "allow" }
    : { behavior: "deny", message: "Declined" };
```